A web developer is reluctant to give up her personal Pro subscription when her agency moves everyone onto a company account. She hands coding tasks to Claude from her terminal every day and works with very long specifications, and she fears that a group plan will take those abilities away.

The Claude Team plan includes everything in Pro, on Standard seats too. She keeps access to all available models and to Claude Code, which lets her delegate coding tasks from concept to completion directly from the terminal. Cowork, projects, knowledge bases and collaboration features are included. The 200k context window gives room for long documents and multi-step conversations, and priority access during high-traffic periods and early access to new features carry over.

Her per-session usage allowance also grows, since Team seats include more than Pro.